**Odd bug report: a user signed in to our app with Claude on their laptop, and afterward refreshes on their desktop broke. Are sessions not independent per device?**

Not always. In signing in with Claude (beta), a fresh sign-in can end the tokens from the person's earlier one, even when those tokens sit on a different device. It applies when both sign-ins include `offline_access` and request nothing beyond the sign-in scopes: `openid`, `email`, `profile` and `offline_access`.

The two earlier tokens end at different moments. The old refresh token stops working at the code exchange, when the new sign-in's authorization code is traded for tokens. The old access token follows within a few minutes. That fits your report: once the laptop exchanged its code, the desktop's refresh token no longer worked.